**The `model` override as a per-session geography switch**

The `model` override accepted at session creation in Claude Managed Agents lets one session depart from its agent's `inference_geo` pin, the setting for which geography serves model requests. Put a different value in the override to re-pin the session, or omit the key to run with no pin:

```json
{"id": "claude-opus-5-6", "inference_geo": "global"}
```

Session creation is the only moment for this, since the pin cannot be changed mid-session. A pin set this way is still validated against the workspace's `allowed_inference_geos`.